**Shortening a growing Claude Fable 5.1 history safely**

As an agent session lengthens, it is tempting to overwrite a run of old turns with a short summary and keep the later turns. On Claude Fable 5.1 that counts as editing earlier history: thinking blocks after the summary fail the Claude API's prefix check, which passes a block only when all prior content is the same, and the prompt cache is lost from that position on. Handing the job to the API avoids making such edits in your own code. The two features for it are server-side compaction and context editing.